Opus 5.5 at low effort with fast mode was the phone line pick in the Claude Cookbook "Latency Optimization on the Claude API," published November 2, 2026. The phone line was ranked by p90 (90th-percentile) time to first token (TTFT), the wait before any response appears, among settings that met a 95% quality bar. This configuration posted a p90 TTFT of 0.65 seconds, 98.8% accuracy and $0.069 per task. All three figures came from a synthetic workload whose tools answer instantly.